**granular-scopes.md in the Zoom plugin**

`skills/oauth/references/granular-scopes.md` is a reference file in the oauth skill of the partner-built Zoom plugin, which lives in Anthropic's knowledge-work-plugins GitHub repository. The file consists of tables that pair each Zoom API endpoint with the granular OAuth scopes it needs, a scope being a permission string such as `dashboard:read:meeting:admin`. Endpoints are grouped by Zoom product area. Under the Zoom Account heading, the tables include Dashboards, Data Requests and Information Barriers, alongside other groups such as Accounts, Roles and Survey Management.